**Q: I'm fairly new to Go and to Anthropic's SDK. My manager asked for user activity analytics for our organization. What should I call, and what type comes back?**

User activity comes from `client.Organization.Analytics.Users.List` in the Anthropic Go SDK (anthropic-sdk-go). Give it your `context.Context` first and an `anthropic.OrganizationAnalyticsUserListParams` value second. The SDK then requests GET /v1/organizations/analytics/users. Two values are returned: a `*pagination.PageCursor[anthropic.AnalyticsUserActivity]`, which is a page whose item type is `anthropic.AnalyticsUserActivity`, and an `error` that you should check before touching the page.

```go
// query is an anthropic.OrganizationAnalyticsUserListParams
page, err := client.Organization.Analytics.Users.List(ctx, query)
if err != nil {
	return err
}
```